The office manager of an architecture firm sees two unfamiliar names in the Claude member list. She does not remember approving either and wants to know which ways into the organization are open.

Three Booleans from the Compliance API endpoint `GET /v1/compliance/organizations/{organization_id}/settings` describe them. `discoverability_enabled` reports whether people can find the organization by their email domain and either join or ask to join. Its admin setting is "Discoverable", in the list of domains, and `discoverable_domains` lists the eligible domains. `invite_link_enabled`, the admin setting "Invite link", reports whether people can join with an invite link.

The third bears on the missing approval. `join_request_auto_approval_enabled`, the admin setting "New member approval", reports whether people can join without an admin's approval when a member invites them or when they find the organization. True means that those two routes need no admin approval.